**Values of a control's `status`**

The `status` field of a control, returned by `GET /v1/compliance/organizations/{organization_id}/security_posture` in Claude's Compliance API, says why the control has its rating. It has 13 documented values: `attestation_not_enabled`, `attested_accepted_risk`, `attested_completed`, `descriptive`, `exceeds_baseline`, `failed`, `failed_check_accepted_risk`, `matches_profile`, `not_applicable`, `not_attested`, `not_evaluated`, `passed` and `review`. The list is not closed. More values can be added, and a control with an unknown one should be counted by its `rating`.